# Worked example: Claude Code fast mode with a Claude Console API key

Priya wants faster responses for a debugging session and tries fast mode, the Claude Code configuration that lowers latency on supported models for a higher price per token.

She starts with `/status` to learn who is billed. The output has an `API key` row, so her requests go to a Claude Console organization. Had it shown a `Login method` row such as `Claude Max account`, she would be on a Claude subscription instead.

Running `/fast` returns "Fast mode unavailable during evaluation. Please purchase credits." Her organization is still on the Console's free Evaluation plan, and fast mode needs a paid organization. Buying credits in Console billing settings removes the message. The usage credits of subscription plans play no part here: a Console organization pays for fast mode per token, together with the rest of its API usage.

Next comes the model, since Console organizations face a condition for each one. Fast mode on Opus 5, which is in research preview, requires that fast mode access be provisioned for the organization. Fast mode on Fable 5.2 or Opus 5.5 also depends on the organization's usage tier.

Her repository is large, so she asks whether a long context changes the rate. It doesn't: fast mode tokens cost more than standard-speed tokens, and that pricing stays flat over the whole 1M token context window.

A week later she opens the Console Cost page, sets a date range that covers the session, and picks **Speed** under **Group by** to see fast mode separately from standard-speed usage. The Usage page offers the same grouping. For a range without any fast mode usage, **Speed** isn't listed.